**Code review: a Go search handler that planned to patch results later**

The pull request adds a `search_documents` tool for the beta tool runner in Anthropic's Go SDK. Its description promises a follow-up that will reword errors and add `cache_control` "after the handler returns, before Claude sees the result."

**Comment 1: errors.** That follow-up can't be built on the Go runner today. Intercepting tool errors before they are sent to Claude is not currently supported. An error returned from the handler is converted internally into a tool result with `is_error: true`. For custom wording, catch the error in the handler and return a result in its place.

**Comment 2: caching.** Editing results is a real runner capability, used to transform output or to enable prompt caching, and Python and TypeScript can edit the `tool_result` block. Go, like C#, has no hook for that outer block. Go does let the handler set `cache_control` on the inner content blocks that it returns.

Suggested revision, where `SearchDocumentsInput` and `runSearch` belong to the application:

```go
searchDocuments, err := toolrunner.NewBetaToolFromJSONSchema(
	"search_documents",
	"Search documents for relevant information.",
	func(ctx context.Context, input SearchDocumentsInput) (anthropic.BetaToolResultBlockParamContentUnion, error) {
		text, err := runSearch(ctx, input.Query)
		if err != nil {
			log.Printf("search failed: %v", err)
			return anthropic.BetaToolResultBlockParamContentUnion{
				OfText: &anthropic.BetaTextBlockParam{
					Text: "Search index is unavailable.",
				},
			}, nil
		}
		return anthropic.BetaToolResultBlockParamContentUnion{
			OfText: &anthropic.BetaTextBlockParam{
				Text:         text,
				CacheControl: anthropic.NewBetaCacheControlEphemeralParam(),
			},
		}, nil
	},
)
if err != nil {
	log.Fatal(err)
}
```

The failure branch returns `nil` as its error, so Claude receives the handler's sentence instead of the converted error. The `log.Printf` line matters because the Go SDK does not log a failed tool.